Suppose a remote MCP server bundles six forms into one reply during a tool call in a Claude chat conversation. Two outcomes are possible: the requests beyond the fourth get cancelled, or Claude rejects that result. Keeping each reply to four or fewer stays within the limit. The rule is the requests-per-result limit for `input_required` results in MCP elicitation, the specification 2026-07-28 feature that lets servers gather input from the person using Claude.